**Is cancelling a message batch the same permission as deleting it on Claude Platform on AWS?**

No, they are two of the five IAM actions that make up a batch's lifecycle. Stopping a batch with `POST /v1/messages/batches/{id}/cancel` needs `CancelBatchInference`. Removing it with `DELETE /v1/messages/batches/{id}` needs `DeleteBatchInference`.

The other three cover the rest. `CreateBatchInference` submits a batch (`POST /v1/messages/batches`), `ListBatchInferences` enumerates batches (`GET /v1/messages/batches`), and `GetBatchInference` reads an individual batch, including its results. In a policy, each name takes the `aws-external-anthropic:` prefix, as in `aws-external-anthropic:CancelBatchInference`. This split lets you allow someone to halt a batch without also allowing them to delete it.